**`run_subagent(model, prompt)`: starting state and tools**

`run_subagent(model, prompt)` opens a brand-new conversation for one subtask in Anthropic's Python orchestration mode example for the Claude API. The message list begins with a single user turn, the subtask prompt:

```python
messages = [{"role": "user", "content": prompt}]
```

Requests use the subagent's own system prompt, `subagent_system`, and `tools=[BASH_TOOL, REPORT_TOOL]`: the `bash_20250124` tool plus the custom `report_findings` tool. The Workflow tool, which performs fan-out, is absent from that list. Note that the example's bash handler has no sandbox; commands run with the permissions of the launching process.